**Automated enforcement of workflow hardening, and its blind spot**

New GitHub Actions workflows in the anthropics/claude-code repository need a manual review, `CLAUDE.md` says, because the automated check recognizes only jobs that run the Claude Code action or mention `ANTHROPIC_FEDERATION_RULE_ID`. Other ways of calling Claude escape it. For the jobs it does see, leaving the `ubuntu-24.04-firewall` runner or breaking the `--permission-mode auto` rule causes a failure. Four allow list problems in `.github/egress-firewall.yaml` cause one too: no file, an empty list, a setting other than `mode: enforce`, or a host containing `*`. The check is `.github/workflows/workflow-hardening.yml`.